**Does the 24-hour cache for Claude structured outputs hold my prompts and responses too?**

*I noticed the caching and wondered how it squares with zero data retention.*

Only the JSON schema is cached. Structured outputs has qualified eligibility for zero data retention (ZDR): your prompts and Claude's outputs are not stored, while the schema is kept for up to 24 hours since its last use. Because the window counts from last use rather than first, sending the same schema again extends it.

Strict tool use, enabled with `strict: true` on a tool, runs through the same grammar pipeline and falls under the same terms. One further condition is part of the eligibility: restrictions apply to Covered Models.